Claude with no tools cannot answer a question that depends on current data. Asked "What's the weather in San Francisco, California?", it has to respond with something like "I'm sorry, but I don't have access to up-to-date weather information." The result is a frustrating experience for people who need real-time data, since Claude could theoretically help them if it had current information. Tools are the means by which Claude gets such outside information.